C++11 is the lowest language standard and Visual Studio 2019 the earliest IDE named for building a Zoom Meeting SDK application on Windows; Visual Studio 2022 and later releases also qualify. On the operating system side, a desktop needs Windows 10 or newer and a server needs Windows Server 2016 or newer, and the build may target 32-bit x86 or 64-bit x64. These minimums come from the Windows reference file of the Meeting SDK skill in the Zoom plugin, found in Anthropic's knowledge-work-plugins repository.